Soil-sample analysis for a greenhouse manager's assistant finishes at odd moments: sometimes while Claude is asking for humidity readings, sometimes after it has said, "I'll report back." The developer needs a rule for where the finished analysis goes.

With async tools on the Claude Messages API, the analysis call was answered with `status: "running"`, and its outcome is a late result, a `tool_result` block with the original `tool_use_id`. Placement depends on Claude's last response:

- If it called tools, such as the humidity lookup, the late result goes in the `user` message that answers those calls.
- If it ended the turn (`stop_reason` of `end_turn`) and wasn't empty, the late result can be the whole `user` message.

Two cases follow separate rules that the app must handle on their own: an empty response, and a response with a server tool call or an MCP connector call that has no result yet.